**A pinned remote session disappeared**

Hana, a data engineer, pinned a coding session on her company's analytics server in spring and left it alone. One morning it was gone from her list, minutes after IT announced a configuration update.

IT had set `codeSessionRetentionIncludeSshAndWsl` to `true` in Claude Desktop on third-party (3P), version 18.19841.0 or later. With that key, the app deletes a Code session on an SSH host or in WSL, together with the app's copy of its conversation on the user's device, once the session has been idle for the `codeSessionRetentionDays` period plus 7 days. A 30-day period therefore means 37 idle days. Pinning gives no protection.

Sessions that have already been idle that long go at the app's first pass after the key reaches the device, which can be within minutes. There is no warning, and the app can't restore them.